**I've built event consumers before and expect to write reconnect logic, dedup and cursor bookkeeping. How much of that is on me with an MCP events client SDK?**

The SDK takes those jobs on. Under the non-normative client SDK guidance of SEP-3415, the MCP Events Extension created 2026-10-05, the client SDK transparently chooses the delivery mode (poll, push or webhook) and then operates it. It runs the poll loops, manages the push stream lifecycle and performs webhook refresh cycles. It also tracks cursors, the opaque server-defined markers used to resume after a disconnect, and deduplicates events by `eventId`. Gaps and the `truncated` flag, which signals skipped events, are handled by the SDK as well, along with reconnection. Your code subscribes, processes the events that arrive and cancels the subscription when it is done.